A data team added a "Run anyway" button to its report-building tool. When the agent's `rm -rf /workspace/reports` command was blocked, an engineer clicked it and got a 400 error.

The button sends a `user.tool_confirmation`, the Claude Managed Agents (beta) event that answers a call waiting for approval. The API accepts it only for events whose `evaluated_permission`, the outcome of the permission check, is `ask`. For an event with any other value, the API rejects the confirmation with a 400 error.

Here `bash` was under the `auto` permission policy, where the server decides whether to allow a call, deny it or ask. The server denied this one, and a client cannot override that denial. The interface should offer approve and deny controls only when `evaluated_permission` is `"ask"`. If a person must review every shell command, the team can set `always_ask` on `bash`.